A new Claude Code slash command should begin with one responsibility, a clear purpose and no frontmatter, gaining complexity gradually while each feature is tested as it is added, according to Anthropic's plugin-dev plugin. The same advice asks for a name that signals what the command does, an `argument-hint` field to document arguments in every case, and usage examples placed in comments. Authors are also told to consider what happens when arguments or files are missing. These seven recommendations form the "Tips for Writing Simple Commands" list in the command-development skill's `simple-commands.md`.